A number such as 0.73 is dismissed as not being information, so no numeric confidence scores appear in the review table. A reviewer gauges confidence from the verbatim quote behind each cell and from whether the cell is marked `unclear` or `needs_review`. Any value that its quote fails to support is to be flagged. This position is listed among the things not done by `/tabular-review`, a skill in the corporate-legal plugin of the anthropics/claude-for-legal repository.